**The access model of the Claude Code Analytics API**

Claude Code usage metrics are served at `/v1/organizations/usage_report/claude_code`, an endpoint of the Admin API on the Claude API. Whether a caller can reach it depends on two things: the kind of account behind the request and the scope of the credential that it presents.

*The account.* The Admin API works with a Claude Console organization, and a company that has one can call the analytics endpoints through it. Two kinds of customer have no direct access. An organization on the claude.ai Team plan is not offered the Admin API. An individual Claude Console account cannot create an Admin API key; its owner must first set up an organization on the Organization settings page at `platform.claude.com/settings/organization`.

*The credential.* Three kinds are accepted:

1. a Console Admin API key;
2. an access token carrying the `org:admin` scope;
3. a personal key or service account key scoped to the organization.

The third kind adds no rights of its own. It acts with the permissions of the user or service account that it belongs to. Scope also draws a hard line: any key confined to a single workspace is unusable here, and workspace keys fall in that group.

*A neighboring API with another key.* Claude Enterprise organizations meet a second, similarly named service. What their claude.ai users do in Claude Code is reported by the Claude Enterprise Analytics API, and that API authenticates with an Analytics API key instead of an Admin API key. An administrator therefore settles which API holds the activity in question before choosing a key type: Admin API credentials for the Claude Code Analytics API, an Analytics API key for the Claude Enterprise Analytics API.